**Detecting unrecognized models from a script that runs Claude Code**

A harness that reads Claude Code's stderr can learn which unrecognized model ID was requested and from which path. It parses a one-line JSON object, taking `model` for the configured model string and `query_source` for the request path. A `query_source` beginning with `agent:` points to a subagent, while `sdk` marks the main conversation of a `-p` run. Unexpected fields should be skipped, because a later version may add more. The JSON follows a single space after the prefix to match on, `[claude-code:unrecognized_model]`.